**All I've got is a web link to an image. I figured I'd have to save it to disk by hand before Claude could look at it. True?**

No manual saving is needed. The Claude Cookbook image tutorial (published March 3, 2024) fetches the image in Python with the `httpx` library, base64-encodes the downloaded bytes, and sends them to the Claude API:

```python
import base64
import httpx

image_response = httpx.get(IMAGE_URL, follow_redirects=True)
image_response.raise_for_status()
IMAGE_DATA = base64.b64encode(image_response.content).decode("utf-8")

image_block = {
    "type": "image",
    "source": {"type": "base64", "media_type": "image/jpeg", "data": IMAGE_DATA},
}
```

`IMAGE_URL` is your link, a JPEG in this case. The `raise_for_status()` call stops the script if the download failed. The image block is the same base64 form used for local files, so it goes into the user message's `content` list exactly as an image read from disk would.